An empty-content system message is the Claude API's cache-preserving way to adjust reasoning effort mid-conversation. Under beta `mid-conversation-output-config-2026-07-01`, the application appends it to `messages` and later turns use the new effort:

```
{"role": "system", "content": [], "output_config": {"effort": ...}}
```

The top-level `effort` stays untouched, because editing it would invalidate the messages cache. Supported models are Claude Opus 5, 5.5 and 5.6, Sonnet 5.5 and 5.6, Fable 5.1 and 5.2, Mythos 5.1 and 5.2, and Haiku 5.5 with thinking on. Availability also depends on the platform.